A developer at an internet provider needs sample conversations for a Claude support prompt. His shortcut is to export a handful of random chat logs, which include rushed replies and one agent who skipped a step.

Anthropic's guidance for Claude customer support prompts points elsewhere: samples should be representative of the ideal customer interaction. They exist to guide Claude's responses, so they should show the conversation the company wants customers to have. The random logs need replacing or rewriting.

Samples can also go beyond plain questions and answers. They may include guardrails, which are the dos and don'ts of dealing with customers, and tool calls, where Claude signals the application to run a tool with arguments Claude specifies. The provider's developer might write one exchange that politely declines a question about a service the company doesn't sell, and another that leads up to an outage-lookup tool. Anthropic recommends at least 4–5 samples.